The `printf` command in the header of the Enterprise Frontier Safeguards (EFS) CloudFormation storage template computes `RoleDigest`, the value that makes a stack's role names its own. It runs in bash or zsh:

```bash
printf %s 'anthropic-efs:<OrganizationId>:<UserProfileId>/<BucketName>' |
  sha256sum | cut -c1-20
```

The output is 20 characters drawn from 0-9 and a-f. When a `UserProfileId` is set, this command must be used. When none is needed, remove `<UserProfileId>` together with the colon before it, or take the value from the Claude Console. On a Mac lacking `sha256sum`, substitute `shasum -a 256`.